`ukg-directory-skill`, shown as UKG Directory in the UKG Anywhere plugin for Claude, answers questions about the UKG directory on a read-only basis. It can say who someone is and give their employment details, work location and work email. Reporting relationships are in scope too: the skill answers who reports to whom, including team rosters and org charts.